**`Skills.Versions.Get`, `Delete` and `Download`: argument order (Anthropic Go SDK, beta)**

`Get`, `Delete` and `Download` on `client.Beta.Skills.Versions` take `version`, not the skill ID, as the string after `ctx`, followed by a params struct. `Get` calls GET /v1/skills/{skill_id}/versions/{version} and returns `*anthropic.BetaSkillVersion`. `Delete` sends DELETE to that path and returns `*anthropic.BetaDeletedSkillVersion`. These are beta methods of the Anthropic Go SDK.

```go
client.Beta.Skills.Versions.Get(ctx context.Context, version string, params anthropic.BetaSkillVersionGetParams) (*anthropic.BetaSkillVersion, error)
client.Beta.Skills.Versions.Delete(ctx context.Context, version string, params anthropic.BetaSkillVersionDeleteParams) (*anthropic.BetaDeletedSkillVersion, error)
client.Beta.Skills.Versions.Download(ctx context.Context, version string, params anthropic.BetaSkillVersionDownloadParams) (*http.Response, error)
```